Timestamps, per-request context and the newest user message differ from one call to the next, so a cached prefix that includes them cannot be shared between calls. A prompt for the Claude Messages API that ends this way has two parts: a static prefix and a varying suffix. Find the boundary between them and mark the final static block, leaving the varying block unmarked. That mark is an explicit `cache_control` breakpoint, and in Claude prompt caching it should always close a prefix that matches exactly across the requests that are supposed to reuse it.